Waybill.ge is a plugin listed in the Claude marketplace. It connects Claude to a company's financial systems in Georgia, and users work with those systems in plain language. Its listing covers RS.GE e-waybills and e-invoices, petroleum special invoices, read-only questions about accounting, deliveries, vehicles and bank accounts, and checks against the public company registry (NAPR) and official NBG exchange rates.